**Inline text or a file: supplying outcome criteria in Managed Agents**

Criteria for a session's outcome can reach Claude Managed Agents (beta) in two ways. They can be written directly into the event as `{type: "text", content}`, or they can sit in a file that the event names as `{type: "file", file_id}`. One of the two has to be present, since the field cannot be left out. Either object is the value of `rubric` on a `user.define_outcome` event, shown here in the inline form:

```json
{
  "type": "user.define_outcome",
  "description": "Build a DCF model for Costco in .xlsx",
  "rubric": { "type": "text", "content": "Every assumption is labeled." }
}
```